# Quick setup and full setup in the ai-governance-legal plugin, compared

The `cold-start-interview` skill of Anthropic's `ai-governance-legal` plugin (claude-for-legal repository) opens with a preamble of 3-4 lines that asks the user to choose between two paths. AIA below stands for AI impact assessment.

| | Quick | Full |
|---|---|---|
| Time | 2 minutes | 15 minutes |
| Covers | Role, practice setting and applicable AI regulatory regimes (EU AI Act, NIST, state AI laws) | Adds use-case registry and red lines, governance tiers, vendor AI playbook positions and escalation matrix |
| Use-case triage | Default thresholds | The user's registry and red lines |
| AIA | Default format | House-style template extracted from a seed assessment |
| Vendor AI | Default positions | The user's playbook positions |
| AI policy commitments | Not asked | Extracted from the user's actual policy |

On the quick path, the questions are limited to Part 0 (role, practice setting, integrations) and regulatory scope. Everything else in the config receives a `[DEFAULT]` marker. The choice is reversible: the first command below runs the whole interview, and the second redoes one part.

```
/ai-governance-legal:cold-start-interview --full
/ai-governance-legal:cold-start-interview --redo <section>
```

The skill gives Claude an argument to offer if the user pushes back on the time cost. Every triage, impact assessment, vendor review and policy-monitor sweep reads from the configuration that the interview writes, so generic configuration yields generic output. Its illustration is a triage that handles a resume-screening tool and an expense-anomaly flagger the same way. According to the skill, three inputs make the difference: whether the user is a builder or a deployer of AI, where the red lines are, and what the user requires from vendors.